"Couldn't load your organization's settings" means the Claude for Microsoft 365 add-in couldn't get its Enterprise Admin Console settings from `api.anthropic.com`. The member first selects "Try again". If that fails, the admin checks that the network allows `api.anthropic.com`. An organization that uses an IP allowlist checks that it includes the address the member connects from. One that uses tenant restrictions checks that they list this organization's ID, which is the "Value" under "Desktop sign-in" on the Connection page.